**Runs that end without the scheduled summary (Anthropic TypeScript SDK)**

Several endings leave a beta tool runner's conversation uncompacted. Leaving the `for await` loop with `break` is one, and hitting `max_iterations` after a turn containing tool calls is another. A final turn that was cut short, such as one stopped at `max_tokens`, causes a skip plus a warning if its tool calls never ran or it can still be resumed; under the resumption beta, so does a cut-short turn whose last complete block is thinking or a server tool's call or result. In each case the compaction pending from `compactBeforeNextTurn()` (beta `compact-2026-09-04`) never runs.